The "iOS Architecture Concept" page belongs to the video-sdk skill of the Zoom plugin, a partner-built Claude plugin in the GitHub repository anthropics/knowledge-work-plugins. It describes an iOS app arranged in a chain. The user interface, written in SwiftUI or UIKit, talks to a component labelled "Session Store / Coordinator". That store in turn calls the Zoom Video SDK for iOS. The file's path is `partner-built/zoom-plugin/skills/video-sdk/ios/concepts/architecture.md`.